**Why a PHP call to Claude outlasts its timeout**

A Claude API call made from PHP can run several times longer than the timeout configured on its HTTP client. The SDK retries an attempt that times out, so the first try and each retry can consume the full limit. Total elapsed time can come to timeout × (`maxRetries` + 1), with backoff between attempts added on top. A 10-second limit with one retry, for example, can take 20 seconds plus backoff. After that the call fails by throwing `Anthropic\Core\Exceptions\APIConnectionException`.